When every Claude API call to Claude Fable 5, 5.1 or 5.2, Claude Mythos 5, 5.1 or 5.2, or Claude Opus 5.6 fails with 400 whatever the body contains, check an organization setting before debugging the JSON. These models carry a data retention requirement; Opus 5.6 has an exception when authorized. Calling `claude-opus-5-5`, which lacks the requirement, avoids the failure, and so does turning retention on. The triggering setting is retention under 30 days or zero data retention, abbreviated ZDR.